# Messaging a finished subagent in Claude Code

A subagent that has completed its work in Claude Code can be opened again and messaged, even once it has dropped off the list or Claude Code has been restarted. To find it, run `/tasks` and go to the row labeled "Earlier in this session", where finished subagents are listed. That row came with Claude Code 2.1.319, released November 6, 2026.